**Our MCP tunnel setup on Helm fails with `this release runs chart 2.x, and this is chart 3.x`. Do we have to upgrade? Our install isn't even named `mcp-tunnel`.**

You can go either way with this Claude Enterprise MCP tunnel error. The chart address tells the versions apart.

**Move to chart 3.** Its chart address contains `tunnel`. Follow the "Upgrading from research preview" procedure, and use a new `values.yaml`.

**Stay on chart 2.** Use the chart address that contains `mcp-tunnel`, and leave `tunnel.connectTokenSecret` out of your values.

Your install's name doesn't change the chart 2 address. A custom name replaces `mcp-tunnel` in most steps and commands, but this address keeps `mcp-tunnel` whatever you called the install.